The Admin and Billing roles in a customer's Claude organization determine who can approve a developer's OAuth app for Linked billing. A user with either one can approve the app on Claude's approval page at `auth.claude.com`, and a user with neither can't. Linked billing, a feature of the beta Claude Platform OAuth service, lets that organization pay for Claude usage in the developer's product.